**Attach and detach calls need a manual beta value**

Attaching a bucket to a workspace, or detaching it, takes one more step than registering the bucket. Registration is an External Storage request, so an Anthropic SDK adds `anthropic-beta: efs-2026-10-01` on its own. Attach and detach are workspace requests, and no SDK language adds the header for them. When using the Enterprise Frontier Safeguards beta through the Admin API, hand `efs-2026-10-01` to the SDK explicitly on any workspace request that sets `inference_data_privacy`.